Some identity providers reject the `offline_access` scope. For third-party (3P) deployments that used the `inferenceVertexWorkforceOidc` configuration with such a provider, Claude Desktop v1.17377.1, released 2026-06-30, offered an optional setting. With it turned on, users saw a sign-in prompt at every expiry of the identity provider token instead of getting a silent refresh. The subfield to enable was `omitOfflineAccess`.